Campaign shapes in the marketing-campaigns skill of anthropics/commerce-agents differ only in two fields, the audience and the objective. An acquisition push names people who have not bought before, and first orders in the window. A win-back names people inactive for a set period, and their activity a month later. A pre-arrival or last-call send names people with a date coming up, and the add-on or sell-through the send should move.